**Building error handling for our Claude Models on Google Cloud (Anthropic managed) integration. What should the on-call note say for 403 versus 404?**

For a 403, look at Google first, since the error can come from there. Check two things:

- `claude.googleapis.com` is enabled on the project.
- The caller has `roles/claude.user` or `roles/claude.admin`. Organization-level routes, whose paths start with `/v1/organizations/`, need `roles/claude.admin`.

If both are fine, troubleshoot it as a regular Claude API 403 Forbidden error.

A 404 `not_found_error` for a model has a different cause: your Anthropic organization doesn't have access to that model. The note should tell the on-call engineer to switch to another model.